`chain_coverage.py` is the script that step 4 of Anthropic's single-agent-loop-kit skill runs before a subagent is converted into a tool:

```bash
python3 <skill folder>/scripts/chain_coverage.py <traces file> .claude/hillclimb/<flow> baseline --exclude <router> --agent <name>
```

Every chain it lists (the subagent running in sequence with other agents) needs a baseline eval task that runs the whole chain and grades its end. The step then reads the "Break map" in `PLAN.md` for rows this kind of change can cause. If a touched chain or break has no task, the instruction is to stop and say so. A chain needs its task before the change; a gap in the break map is the person's call.